Whether a business can make payroll depends on its balance rather than on its net change, so a forecast needs a real opening figure. Claude is therefore directed to retrieve that balance, or to ask what the business account holds and as of which date, and an assumed number is ruled out. Should no one know it, the heading "no opening balance — net change only" goes on the output and the risk flags omit cash-on-hand. This instruction is part of the cash-flow-snapshot skill in Anthropic's Small Business plugin.